A developer of a greenhouse-monitoring service wants to know which file to edit when changing tunnel routes, and which container is allowed to alter the certificates stored on the host.

The volume mounts in the reference Docker Compose file for MCP tunnels on Claude Platform (research preview) settle both questions. Here is the programmatic-access version:

```yaml
setup:
  volumes:
    - ./data:/data

mcp-proxy:
  volumes:
    - ./config/mcp-proxy.yaml:/etc/mcp-gateway/config.yaml:ro
    - ./data:/data:ro
```

Routes are edited on the host in `./config/mcp-proxy.yaml`, which the `mcp-proxy` service sees as `/etc/mcp-gateway/config.yaml`. The proxy also gets `./data` at `/data`. Both of its mounts end in `:ro`, so it can read the config and credentials but cannot change them. The `setup` service, which provisions the credentials, mounts `./data:/data` without that suffix and therefore has write access.